Priya maintains a .NET service for a logistics company, and her automated dependency tool has opened a pull request that moves Anthropic.GoogleCloud from 0.3.0 to 1.0.0. Her habit is to merge such updates once the build turns green, but she wants to know whether this one deserves a closer look.

It does. Anthropic.GoogleCloud is the Google Cloud package of the Anthropic C# SDK, developed in the anthropics/anthropic-sdk-csharp repository. Its version 1.0.0, released on 2026-10-21, added support for the new API version 2026-10-21. The changelog listed that addition twice: once as a feature and once under breaking changes. Priya needs 1.0.0 if she wants the release that brought support for API version 2026-10-21, and because the change was flagged as breaking, she takes the pull request out of auto-merge and tests her service against it first.